Bringing Claude's reasoning straight into a security team's detection and response work was the aim of an AI launch by a small North American cybersecurity company profiled in an Anthropic case study. The company reaches Claude through Amazon Bedrock, and the case study records it as a Claude Platform customer partnered with AWS. That company is Panther, which builds a security monitoring platform for the cloud.